**Having a Claude Code review apply its own findings**

By default, a bug review in Claude Code is instructed only to report what it finds. When you want Claude to go on and change your working tree to address the findings, add a flag:

```text
/code-review --fix
```

Your permission mode still governs whatever gets edited, whether or not you pass the flag, so expect that you might need to approve changes. The flag that turns `/code-review` from report-only into report-and-apply is `--fix`.